Claude was used by business analysts in the Claude Code pilot at telemedicine provider Medgate to create technical specifications from stakeholder requirements. According to Anthropic's case study, this ensured that nothing was lost in translation between healthcare professionals, compliance teams and developers. One analyst said of Claude: "It suggests edge cases we might miss and ensures our specs account for all regulatory scenarios."